**Fixing "No file checkpoint found for this message"**

The Claude Agent SDK error "No file checkpoint found for this message" reports missing checkpoint data for a user message UUID. To fix it, set `enable_file_checkpointing=True` (Python) or `enableFileCheckpointing: true` (TypeScript) on the original session, capture the first user message UUID, and let the session complete fully. Then resume with an empty prompt and call rewind once. This Python code performs the last step with the saved `session_id` and `checkpoint_id`:

```python
async with ClaudeSDKClient(
    ClaudeAgentOptions(enable_file_checkpointing=True, resume=session_id)
) as client:
    await client.query("")
    async for message in client.receive_response():
        await client.rewind_files(checkpoint_id)
        break
```